**Stepping in when Claude Code needs help with an approved plan**

A user will sometimes have to intervene while Claude Code carries out an approved plan, even though Claude tries its best at troubleshooting before calling the plan finished. What helps steer Claude's next decisions at that point is context about how the work arrived at its results. That context is available after execution when the work began in Plan Mode, the mode in which Claude reads files and runs shell commands to plan before any files are edited.